**Years of habit tell me `end_turn` means "conversation step finished, return to the caller". Does that still hold once some of my Claude API tools are async?**

Only when no call is still running. An async tool is one whose slow call you answer right away with `status: "running"`, which means you still owe Claude the real result. If your loop exits at `end_turn` while such a call is in progress, that result never gets sent. So the loop keeps going past `end_turn` for as long as any call is running, and sends the result when it's ready.

Track your running calls and make them part of the exit condition. You have to write this loop by hand: the SDK tool runner (beta) doesn't support async tools.